HubSpot's built-in association type IDs are numbers that identify the kind of link between two CRM object types, and they are directional: `contact_to_company` is not the same as `company_to_contact`. The HubSpot API reference in `anthropics/claude-tag-plugins` lists IDs for the common pairs but advises discovering them live when in doubt. It gives two reasons. A stale or misremembered ID silently links the wrong records, and an account may define custom labels that the built-in list does not include.

```
GET /crm/v4/associations/{from}/{to}/labels
```